Some of a customer's connections might be ended and others not when the Claude API unlink endpoint (`POST /v1/user_profiles/{id}/unlink`) answers `503`. For Linked billing, in the Claude Platform OAuth beta, the fix has no deadline. Gather the `connection_id` values you had on record before the failing request and revoke them one by one. Whatever remained gets ended, and a connection that the customer made in the meantime isn't affected. The call for this is the revocation request, sent to `auth.claude.com` with your app's client authentication.